A contractor changes a few lines in an old module that has known flaws and thin tests. She expects an automated review to list all of them, yet Anthropic's code-review plugin (anthropics/claude-plugins-official) is written to leave those alone. Its `/code-review` command gives agents a list of false positives not to flag, used in both the review and validation steps.

Pre-existing issues are on the list, along with things that look like bugs but are actually correct and pedantic nitpicks that a senior engineer would not flag. Issues that a linter will catch are excluded too, and agents are told not to run the linter to verify. General code quality concerns, such as lack of test coverage or general security issues, are skipped unless a CLAUDE.md guideline file explicitly requires them. The last entry covers issues mentioned in CLAUDE.md but explicitly silenced in the code, for example through a lint ignore comment.